**Q: What do I actually get back from /balance-sheet in the Arfiti plugin for Claude?**

The `/balance-sheet` command presents the balance sheet from the Arfiti server, together with several additions. According to the plugin's listing in the Claude marketplace, it shows the server's reconciliation verdict and an earnings bridge. A comparison is optional. It also gives liquidity ratios, which are labelled. To lay out the report, the command uses the script `format_balance_sheet.py`. That differs from the plugin's `/cash-flow` command, which has no formatter and shows the server's rows and totals as they are returned.